Once OAuth is set up for an MCP server behind a Claude Enterprise MCP tunnel, you need to find out whether members can actually sign in from Claude. The test is to go through the flow yourself: start the connection, complete the sign-in with your identity provider, and grant your approval for access. You begin by connecting the server's connector, the entry that an Owner added for that server, and the place to do so is your own connector settings in claude.ai.